"Zero retention," reads the label on an architecture diagram for a craft brewery's tasting-notes writer. The developer added it after attaching the company's own encryption key and switching off review by Anthropic staff in a Claude Platform workspace. The workspace has no bucket in the brewery's cloud account.

The label is wrong. This setup is Enterprise Data Controls, a set of features for workspaces that are eligible for Enterprise Frontier Safeguards (EFS, in beta) but stay on Anthropic-managed storage. It allows a customer-managed key (CMEK) and, on Claude Platform, turning off Anthropic Human Review.

Anthropic still stores the workspace's Sealed Safety Data, meaning its encrypted prompts, responses, and model reasoning. For that reason Enterprise Data Controls is neither EFS nor Zero Data Retention (ZDR). EFS writes Sealed Safety Data to storage that the customer owns. The developer relabels the box "Enterprise Data Controls."